**A new user signs in with Claude, and my database returns an account for their email. Why does my reviewer want a second check in application code?**

Your reviewer is right. In Sign in with Claude, a beta service, you look for an existing account with the same address when the user's `sub` (their ID in your app) is new. You search by the `email` claim in the ID token, the signed JWT that describes the user, and you ignore case. The database might also match addresses that aren't the same, which could let this user into another person's account. Treat the results as candidates and compare each one with the claim yourself: lowercase only A to Z in both, then require identical addresses. An account that fails the comparison stays unchanged.